# How Claude Code times MCP tool calls

A tool call to an MCP server is a request that someone has to wait for. After Claude calls an MCP tool, Claude Code holds the call open until the tool responds. A tool that stays silent for too long causes the call to time out, and Claude receives an error message in place of a result.

The limit that governs this wait is Claude Code's built-in **idle timeout**. Claude Code starts a timer at the moment Claude calls the tool. Should the timer reach the idle timeout before the tool finishes, Claude Code ends the call. The default length depends on how Claude Code connects to the server:

| Connection | Default idle timeout |
|---|---|
| Server at a URL, over HTTP | Five minutes |
| Server on your own computer, over stdio | 30 minutes |

A tool can keep the timer from running out by sending **progress updates**, formally called progress notifications. Each one is a short message saying how far along the tool is, and each one sets the timer back to zero. People treat a large download much the same way: they wait while the bar moves and cancel once it has stalled for several minutes.

The idle timeout caps the gap between messages, and it places no cap on the tool's total running time. A tool reached over HTTP can work for 12 minutes under a five-minute idle timeout, provided it reports about once a minute. A long-running tool in Claude Code therefore needs to keep sending updates until its work is done.

This rule is specific to Claude Code. The Claude app limits the total time of a tool call, to four minutes for a remote MCP server on the web and desktop, so progress updates alone cannot keep a long call running there.